**Our CI builds the request params offline to test structured outputs schemas with the Claude Java SDK. If that goes green, is the schema safe to ship?**

Not necessarily. `outputConfig(Class<T>)` runs local validation, meaning the SDK checks the derived schema without sending a request. That check looks for constraint keywords that structured outputs don't support. It doesn't examine the values given to those keywords. The Claude API performs its own remote validation when it receives the request, and a bad value can fail there.

```java
static class Ticket {
    @Schema(format = "some-unsupported-format")
    public String code;
}
```

With `.outputConfig(Ticket.class)`, this might pass locally, since the unsupported part is the `"format"` value, and then cause a remote error. An offline CI run covers keywords only, so send an actual request to confirm that the API accepts the values.